Extracting ASC 606 data in Claude Cowork touches two systems: the one holding signed contracts and the one holding the books. For each tool Claude should work with, the user adds a connector and stays in control of permissions and access. Reading executed contracts, amendments and order forms directly from the CLM (contract lifecycle management system) is handled by the Ironclad connector. Filling the revenue recognition schedule and seeing what is already booked for a customer goes through the NetSuite connector.